A graduate student has just submitted an idea for a new notebook and now stares at an open ticket with no idea what comes next. The Issue & Contribution Guidelines for Claude Cookbooks (anthropics/claude-cookbooks on GitHub) lay out four stages after an issue is submitted.

In **Triage**, the maintainers label and categorize the issue. In **Discussion**, they may ask clarifying questions. In **Decision**, which applies to proposals like his, they indicate whether the idea fits their roadmap. In **Action**, accepted items get scheduled for work or for pull request (PR) review. For the student, this means a label should appear first, a follow-up question might arrive, and scheduling comes only if the proposal is accepted.